**Jeff Rubin's three signs that Syracuse's Claude rollout was working**

Jeff Rubin, Syracuse University's Senior Vice President and Chief Digital Officer, named three examples of how he knew the university's Claude rollout was working. As quoted in Anthropic's case study: "When a professor redesigns an exam and scores jump 12 points, when a budget officer finishes in minutes what used to take hours, when a dean pulls a donor report that used to take two weeks; that's when you know it's working."